**Checklist: what to gather before contacting Anthropic support about a failed Claude API call**

- [ ] **The request ID.** The Claude API assigns a unique identifier to each response and sends it in the `request-id` header, in a form like `req_018EeWyXxfu5pfWkrYcMdjWG`. If you saved the JSON body of an error, its `request_id` field holds the same value. A ticket that quotes it helps support resolve the issue quickly.

- [ ] **The right place to read it.** For a call that succeeded but still needs a look, take the ID from the response; in the Python SDK that is `message._request_id` on the object that `client.messages.create(...)` returns. For a call that ended in an error response, take it from the SDK error, where Python calls it `request_id`.

- [ ] **The right ID of two, on Claude Platform on AWS.** Responses there carry `x-amzn-requestid`, the primary AWS ID, and `request-id`, the secondary Anthropic ID. Anthropic tickets take `request-id`. The AWS ID is indexed in CloudTrail, so use it for CloudTrail lookups, and read it with the SDK's raw-response accessor.

- [ ] **A check for an error with a known fix.** A 400 `invalid_request_error` may start with a block position such as `messages.1.content.0` and continue:

```text
`thinking` or `redacted_thinking` blocks in the latest assistant message cannot be modified. These blocks must remain as they were in the original response.
```

That wording means the thinking blocks your code resent differ from the ones the API returned. It is separate from the prefix check failure, whose message says a block is bound to a different conversation, and setting `prefix_mismatch_behavior` might not clear it.